**Q: We're on Google Cloud and writing TypeScript, so I assume `@anthropic-ai/vertex-sdk` is the only Anthropic package that applies to us?**

It is one of two for Google Cloud, and the right choice depends on which endpoint you call. Anthropic's TypeScript packages divide up this way:

- `@anthropic-ai/google-cloud-sdk` targets Claude Models on Google Cloud (Anthropic managed), the first-party Claude API served through Google Cloud.
- `@anthropic-ai/vertex-sdk` targets the `:rawPredict` publisher-model API.
- `@anthropic-ai/sdk` targets the direct Claude API at api.anthropic.com.

If your team uses the Anthropic-managed offering on Google Cloud, install `@anthropic-ai/google-cloud-sdk`. Keep `@anthropic-ai/vertex-sdk` for code that calls `:rawPredict`, and use `@anthropic-ai/sdk` when you call api.anthropic.com directly.